**Measuring whether a Claude summary uses the reference's terminology**

To see whether a Claude-generated legal summary shares phrasing and terms with a reference summary, a developer can look at n-grams, meaning short word sequences, and measure how precisely those in the generated text match the references. Similar phrases and terminology push the score up. The metric that works this way is the BLEU score. Machine translation was its first purpose, but it can be adapted for evaluating summarization prompts as part of an empirical evaluation.